When several Claude Cowork skills have proved themselves and the whole team should be using them, the efficient way to scale them is to bundle them together. Two tests mark a good candidate. First, the skill has gone through evals. Second, it works for people other than its author, on their own use cases. The bundle that carries these skills to the rest of the team is called a plugin.